**Where Claude Sonnet 5.5 puts its notes between tool calls**

An agent built on Claude Sonnet 5.5 with up-front thinking turned off goes into its response without thinking first. Its brief updates from one tool call to the next still arrive, and the Claude API delivers them as thinking blocks. A parser that treats any thinking block as proof that the setting failed would be mistaken. This is the expected behavior of the following setting, which requires effort of `high` or below:

```json
{
  "thinking": {"type": "between_tools"}
}
```